**How to register adoption gates for a Claude cost-reduction search**

An adoption gate is a pass-or-fail test that a candidate change must meet before it replaces the incumbent, the configuration that the Claude app currently holds. In an eval-driven cost search, candidates are prompt edits, effort cuts and model swaps. There are three gates, all three must pass, and they are written down before round 1.

1. **Name the quality band.** Decide how far the candidate's held-out score may sit from the incumbent's score. State that band before anything runs.
2. **Register the cost margin.** The candidate has to be strictly cheaper, and by more than the margin that you register. Record the pricing basis at which cost is measured, such as which price sheet applies and whether the figures are cache-adjusted.
3. **Write the predicted mechanism.** Each candidate says how it will save money, and that mechanism has to show in the measurements. An edit described as removing duplicate lookups must produce fewer tool calls. A lower bill alone does not satisfy the gate.

A plan entry can be as short as this template:

```text
Quality band:  held-out score within <band> of incumbent
Cost margin:   cheaper by more than <margin>, at <pricing basis>
Mechanism:     <predicted change> visible in <measurement>
```

Keep the entry after the rounds finish. The search ends with a joint confirm run of the full (model, prompt, effort) configuration, and that run reports against these same three gates.